**Q: I cloned Anthropic's oncall-kit repo and found `skills/triage/references/merge-queue.md`. Are the incidents in it real, and am I supposed to use it as is?**

No on both counts. In the anthropics/oncall-kit repository on GitHub, that file is a worked example of a triage reference for merge-queue problems. Its content is fictional and set in the kit's made-up "webshop-CI" universe, so incident IDs such as INC-104 are invented for illustration. The real version comes from setup: the Mine phase of `oncall-setup` drafts it from your own team's incident history, using the same structure. If your on-call doesn't have merge-queue failures as a class at all, the file's header tells you to delete it.